**Built-in model routing**

Built-in model routing applies to Claude apps gateway upstreams that have neither a `models` list nor a `groups` list. The gateway tries built-in Claude models on them in order. Where the model's `upstream_model:` map (upstream name to model ID) has no entry, it sends the provider's default ID. For a built-in model that the provider has a default ID for, the map decides which ID the upstream receives, not whether the upstream is tried.